**Asked a colleague for Claude Fable 5.1's safety report and got a platform.claude.com link full of instructions to the model. Wrong doc?**

Wrong doc, and an easy mix-up, because two Claude Fable 5.1 documents have nearly the same name.

What you received is likely the system prompt page, https://platform.claude.com/docs/en/release-notes/system-prompts/claude-fable-5-1. It holds the prompt that Claude Fable 5.1 uses on claude.ai and the Claude apps.

What you asked for is the system card, https://www.anthropic.com/claude-fable-5-1-mythos-5-1-system-card. It holds safety evaluations and deployment decisions, and it covers Claude Mythos 5.1 as well as Claude Fable 5.1.

The domain tells these two apart: the prompt is on platform.claude.com, and the card is on www.anthropic.com.